`build-report.mjs` builds the full viewer for a Claude app eval in the claude-api skill's tooling. Its report has a sortable per-case table with every metric's score and side-channel columns, click-through transcripts that render tool calls and attachments, per-round diffs, and trend charts. Neither the script nor its `lib/` directory is extracted with the skill, so it is usually absent and `build-report-lite.mjs` is run instead.